`Remote Control doesn’t show this conversation’s earlier messages on your other devices` is a Claude Code message about a Remote Control session, which runs on one computer and is viewed from other devices. A related message begins with `Earlier messages aren’t shown here because`. Both have the same fix: go to the computer that runs the session and read the earlier messages there.